`Authentication failed`, delivered as a `401` with the error `authentication_error`, is a response that a Google Cloud workload can receive when it tries to swap its identity token for a Claude API access token through Workload Identity Federation. The response is opaque and does not explain the denial. To learn why the exchange was refused, open the Claude Console and go to the authentication history page: `platform.claude.com/keys/workload-identity?tab=history`.